While a Claude for Government tenant has no single sign-on connection yet, its tenant administrators still need a way in, so the web portal sends them a link by email. The same route remains as a fallback for administrators after the identity provider is connected, working for addresses at a verified domain. To use it, enter your email address, select Email me a sign-in link, and follow the link from your inbox.